**`inferenceModels` as a prefix limit**

`inferenceModels` can restrict Claude Desktop on 3P (third-party inference) with Amazon Bedrock to one inference-profile prefix, the leading part of a profile ID. An administrator sets the key to IDs that carry only that prefix, such as `eu.`, and both sessions and sub-agents are then limited to models with it. Under such a list, a sub-agent uses either a listed ID or the session's own model.